Two web interfaces share the word "console". One is found at platform.claude.com and is named the Claude Console. The other is served by a self-hosted Claude Managed Agents server and displays nothing beyond that server's own contents. If the page you are viewing comes from your self-hosted server's address, you are in the second one, the console on your server.